# One person or everyone: comparing calls in the Zoom Video SDK for Web

Some operations in the Zoom Video SDK for Web come in two forms, one that touches a single participant and one that reaches the whole session. The web reference in the partner-built Zoom plugin (anthropics/knowledge-work-plugins) shows this for leaving and for chat.

| Operation | Single participant | Whole session |
|---|---|---|
| Leaving | `await client.leave()` takes the caller out and the others stay | `await client.leave(true)` ends the session for all participants (host only) |
| Chat | `await chatClient.sendToUser(userId, 'Private message')` | `await chatClient.send('Hello, everyone!')` |

The two pairs differ in how the scope is chosen. Leaving uses one method with an optional `true` argument, and only the host can pass it to end the session. Chat uses two separate methods on a chat client, which the app obtains from `client.getChatClient()`.

Listeners are also split between two objects. According to the reference, the chat client carries the chat events: `chat-on` signals that chat is ready, and `chat-on-message` delivers incoming messages with `message`, `sender` and `timestamp`.

```javascript
chatClient.on('chat-on-message', (payload) => {
  const { message, sender, timestamp } = payload;
  console.log(`${sender.name}: ${message}`);
});
```

The main client carries the session events that the reference says every app must listen for with `client.on()`. Those are `user-added` for a join, `user-removed` for a departure, `user-updated` for changes such as mute or video, `peer-video-state-change` for another participant's video turning on or off, and `connection-change`, where `payload.state` may be 'Connected', 'Closed', 'Reconnecting' or another value.